Variant `v1` in the support-desk example plan of Anthropic's single-agent-loop-kit repository was the first item on the worklist, and it was compared with `baseline`, the system as it started. The change folded the `returns` subagent into the main agent as a skill plus tools, and the router became the main agent. The plan, from an audit dated 2026-10-08, listed two loose ends for this item: the with/without-skill check had not yet been run, and the returns subagent code had not been deleted yet.